Priya, a backend engineer at an outdoor-gear retailer, is sketching a chat assistant for shoppers and has drawn a box that sorts each message by intent and passes it to a specialist bot. A colleague suggests she compare her sketch with the reference agents in the GitHub repository anthropics/commerce-agents before building that box.

The reference agents do without it. One model owns the whole conversation, and there is no router, classifier or hand-off. A turn is a call to `ShoppingAgent.stream_turn` or `MerchantAgent.stream_turn`, found in each runtime's `orchestrator.py`. During the turn the model reads the cached prompt, calls tools, and ends with text plus presentation calls. When one round contains several tool calls, they run concurrently. If Priya follows the reference, her diagram becomes a single loop for the shopping role, with `ShoppingAgent.stream_turn` as the unit of work.